**Two reasons a tier can't be picked**

Lionel is onboarding three new researchers at a state energy office. When he tries to place them on the tiers their supervisor requested, two of the options won't select, and he assumes the page is broken.

The **Seat tier** dropdown on a user's card in the Claude for Government **Users** page blocks tiers in two cases, and the labels say which. A tier marked **(at capacity)** has no seats remaining, so it can't be chosen. A tier listed under **No seats in this organization** is one the organization has no seats on, and it stays unselectable until the organization is given seats on it. Lionel should read the label first, since the second case needs seats granted to his organization.